Right after an admin opened up the payments code to her Slack channel, Rosa, a backend developer, typed "@Claude why is the refund test failing?" She assumed Claude would already have the code in front of it.

In Claude Tag, granting a GitHub repository to a channel makes that repository available to clone, and nothing more happens until someone asks for it. The code doesn't enter a session until a request names the repository. Rosa's question named none, so the grant alone didn't bring the code in.

She rewrites the request with the repository's name:

```
@Claude in the payments-service repository, why is the refund test failing?
```

She sends it in a new thread, because the grant was just made and a new thread picks up every configuration change.